**Minimum GitLab token permissions for syncing a plugin marketplace to a claude.ai org? Read-only is all I want to grant.**

It depends on the token type:

* **Legacy token**: the `read_api` scope
* **Fine-grained token**: **Project: Read**, **Branch: Read**, and **Repository: Read**

Both kinds need the Reporter role or higher. That set lets claude.ai's organization sync read the marketplace, which is the GitLab project listing your plugins. It isn't enough for Claude to create the webhook behind automatic sync, which takes broader permissions and the Maintainer role; with a read-only token, that webhook gets added in GitLab instead. The token goes into your organization's GitLab configuration, a public beta feature.